An administrator who is told by the Claude Tag docs to look at the top of the Claude Tag admin page for `Enable Claude Tag in Slack` should go by location, since a switch with that exact name sits on the Slack page and is a different control. The one intended at the top of the admin page is `Enable Claude Tag`, which must be on for Claude Tag on an Enterprise plan.